**Stopping proxy-set headers from being echoed to a sandboxed client**

A header that a `filterRequest` decision sets could come back to the client if the response echoed the request. The Anthropic Sandbox Runtime (srt) prevents this while `filterRequest` is configured by replying 405 to the two methods that would do so, without consulting the callback, both over plain HTTP and within terminated tunnels, and by logging a violation. Those methods are `TRACE` and `TRACK`. Runtime parsers treat `TRACK` differently: Bun 1.3 closes the connection unanswered, whereas Node and Bun 1.4 return 400 before the request reaches the proxy.